A developer at a ski-resort ticketing company inherits a deployment script full of `CMA_` variables and needs to know which ones govern the automated session reviews. On self-hosted Claude Managed Agents those reviews are risk detection, and each variable corresponds to a key in the server's settings file:

| Environment variable | Settings key | Purpose |
| --- | --- | --- |
| `CMA_RISK_DETECTION__SERVE` | `risk_detection.serve` | Whether the server offers risk detection |
| `CMA_RISK_DETECTION__RETENTION_AGE` | `risk_detection.retention_age` | How long reviews and past checks are kept |
| `CMA_CONSOLE__TIMEZONE` | `console.timezone` | Time zone of the daily check and of times in emails |

Note the double underscore where the key has a dot. If the ticketing server runs on Docker Compose or Kubernetes, the variables are the wrong place: put these settings in the file, then apply the change.